**My Claude Tag trust policy already checks the issuer and audience. Can I drop the `sub` condition, or at least loosen it with a wildcard?**

Keep it. Tokens from every organization share the issuer `https://identity.anthropic.com/agents` and the audience `sts.amazonaws.com`, so the condition on the token's subject is the only thing that limits the IAM role to your organization. It looks like this:

```json
"StringLike": {
  "identity.anthropic.com/agents:sub": "wimse://identity.anthropic.com/org/org_01Hx7rQkPzT9sN3mVbJw2eYd/agent/*"
}
```

Use your own organization ID in place of the example one. The `*` may replace only the agent ID at the end; never put a wildcard before `/agent/`. Leave this prefix condition under `StringLike` too, because `StringEquals` on the prefix never matches.